# Division of labor: what the self-hosted sandbox runbook asks of Claude and of the user

`managed-agents/self-hosted-sandboxes/CLAUDE.md` in anthropics/claude-quickstarts is the runbook for the four poller demos that run Managed Agents sessions in self-hosted sandboxes: `docker/`, `docker-memory/`, `archil/` and `openshell/`. Design explanations live in the `README.md` files. The runbook separates work Claude carries out from points where the user is involved.

**Checks Claude runs on the host**

- `docker version` must work for the current user.
- The `ant` CLI must be version 2.0 or later, and `jq` must be on PATH.
- `ant auth status` must show a login, or else the user exports `ANTHROPIC_API_KEY`. Placing it in `.env` is not enough, because the CLI does not read that file on its own.
- The Python SDK is not on the list, since it runs only in the `docker-memory/` image.
- For `openshell/`, Docker must be 28 or later, `openshell --version` must print 0.1.x (the 0.0.x CLI differs), and `openshell sandbox list` must succeed. `openshell status` proves nothing about the gateway, as it exits 0 with none configured.

**Points where Claude turns to the user first**

- Claude asks before running the pinned OpenShell install command, which adds a system package and starts the gateway as a user service.
- Re-running `ant apply` after an edit normally updates the same resources in place as a new agent version. A `refusing to apply` message signals a resource changed or archived in the Console, and Claude shows the printed reason before considering `--force`.

**The step only the user can do**

The user mints the environment key in the Console under Environments, the newly applied environment, Keys. They run `cp .env.example .env` and add `ANTHROPIC_ENVIRONMENT_KEY=...`, since the example line is commented out. Claude never echoes or logs the key.